**Q: Newbie question. What exactly is an "OAuth app" on Claude Platform, and will my customers ever see anything from it?**

Think of it as your product's registration with Anthropic for Claude Platform OAuth, the beta service that lets people approve your product's requests with their Claude account. An Admin of your Claude organization creates it in the Claude Console, and it gives your product a client ID.

Customers do see parts of it. When they reach Claude's approval page, they're shown the app's name, its logo, and what it asks for, so choose a name and logo that they'll recognize as yours. As a beta, the service's behavior can change.